**My filter matches anything ending in "tool_use". Problem?**

*Anthropic Python SDK. I use `block.type.endswith("tool_use")` to decide what needs a result. I assumed every tool call needs an answer.*

That filter is too wide, because it also catches `server_tool_use` blocks. Those are calls to tools that the Claude API executes itself, such as web fetch, and your code never supplies a `tool_result` for them. Test for equality so that only client tool calls are answered:

```python
tool_results = [
    {
        "type": "tool_result",
        "tool_use_id": block.id,
        # Replace the fixed string with your tool's real output.
        "content": "Linux demo-host 6.8.0-52-generic x86_64 GNU/Linux",
    }
    for block in response.content
    if block.type == "tool_use"
]
```

Here `response` is what `client.messages.create` returned. Each entry takes `block.id` as its `tool_use_id` and the tool's output as its `content`.